A tech lead at a logistics startup notices that automated pull request feedback is a jumble: a null check, a logging concern and a missing requirement all arrive looking alike. She wants each comment to say what kind of problem it is.

Anthropic's "The AI-native SDLC playbook" (Louis Claxton, August 21, 2026) handles this in REVIEW.md, the review policy the tech lead writes at the repo root. Its sample divides review into three passes and has every finding tagged with the pass that produced it:

```markdown
## Passes
Run three passes and tag each finding with its pass:
- Bugs: logic errors, broken edge cases, subtle regressions
- Security: injection risks, authentication gaps, PII in logs
- Compliance: the change matches spec.md, plan.md and our design principles
```

Compliance here means matching spec.md (the spec), plan.md (the implementation plan) and the team's design principles. The policy applies to all PRs.